**Q: I found a file called prompts/canopy/BUILD_PLAN.md in one of Anthropic's GitHub repos. What is it, and how does it decide whether the result is any good?**

That file is the Canopy build plan, part of the repository anthropics/riv2025-long-horizon-coding-agent-demo. Anthropic built the repository for the AWS re:Invent 2025 demo, and it is now archived and no longer maintained. The plan is a specification handed to an autonomous coding agent. It describes Canopy, a JIRA-like project management application with issues, sprints, Kanban boards, epics and dashboards.

To judge the finished app, the plan lists success criteria under five headings: functionality, user experience, technical quality, visual design and build. Each heading holds a short checklist. Functionality includes search returning results in under 100ms, for example, and the build heading covers what `npm run build` must produce in dist/.